**`setup.force` and `setup.skip`**

`setup.force` (Helm) and `setup.skip` (Argo CD) control reruns of setup for a Claude Enterprise MCP tunnel. On Helm, when neither the first install nor an upgrade failed, leave the release installed and apply the change; with your own certificate authority (CA), add this after `-f values.yaml`:

```bash
--set setup.force=true
```

On Argo CD, set `setup.skip: false` and start a full sync. With your own CA, return `setup.skip` to `true` afterward. Research preview tunnels follow this on release 3.0.0 or later.